An editable `values.yaml` comes first when installing Claude Platform MCP tunnels (research preview) on Kubernetes, since the `api.wif.*` keys and the routes to your MCP servers go into it. Rather than writing the file from nothing, start from the defaults that the chart publishes in Anthropic's public registry. For version 2.1.0 of the `mcp-tunnel` chart, `helm show values` fetches them:

```bash
helm show values \
  oci://us-docker.pkg.dev/anthropic-public-registry/charts/mcp-tunnel \
  --version 2.1.0 > values.yaml
```